A finance analyst at an agency loads Claude usage into a spreadsheet. She finds the product column empty and the dates not lining up with her office's local days, and wonders whether the data is broken.

The data comes from the Claude for Government Analytics API, a read-only API in beta, and both results are expected. Each row's `starting_at` and `ending_at` state the period it covers, always in UTC. The `group` object shows what the row is split by. A field there is `null` when the request doesn't group by it, or when the usage has no value for it. Her request used only `group_by[]=model`, so she gets:

```json
"group": {
  "product": null,
  "model": "claude-sonnet-5-5",
  "actor": null
}
```

To fill in the product column, she adds `group_by[]=product`. A `null` can still appear for usage that has no product value.